**Q: I'm a fairly new agent and I keep losing track of fresh leads, and honestly I never know which person to phone first in the morning. Would the Zapier for Real Estate plugin for Claude do anything about that?**

According to its listing in the Claude marketplace, Zapier for Real Estate addresses both problems. The listing says the plugin can text new leads within minutes and can rank who to call first. For keeping track of people, it says the plugin can find and update contacts and add notes and tasks. These lead tasks are described for Follow Up Boss, kvCORE and Lofty. The "within minutes" timing is the listing's own claim about how quickly new leads get a text.